Only one copywriter at an advertising agency lost Claude access after the agency's Claude Enterprise migration. Her teammates are working normally, and she remembers that an admin once set her personal spending cap to $0.

That cap is the cause. Spend limits set for individual users stay in place when Anthropic converts Standard and Premium seats to usage-based Claude Enterprise seats, but they count differently. On Standard and Premium seats, a per-user limit counts only usage credits, which the settings call "extra usage". On usage-based seats, it counts all of the user's usage. A user with a $0 limit is blocked right after migration, and one with a very low limit, such as $1, can be blocked soon after. The Primary Owner or an Owner can raise her limit in Organization settings → Usage, under Spend limits by user.